Caps, thresholds, fees and purchase price references are recorded in Anthropic's corporate-legal tabular review as a number with a currency code, under the `currency` type. Term lengths, notice periods and survival periods take a number with a unit under `duration`. Effective dates, expirations and termination notice deadlines go in as ISO dates under `date`, and counts, percentages and page references go in as plain numbers under `number`. The `tabular-review` skill of the `corporate-legal` plugin specifies these four formats among its column types.